`members` and `targets` are the two sub-resources of a phone role in the Zoom Phone API, and each one supports GET, POST and DELETE. At `/phone/roles/{roleId}/members`, those methods correspond to `ListRoleMembers`, `AddRoleMembers` and `DelRoleMembers`. At `/phone/roles/{roleId}/targets`, they correspond to `ListPhoneRoleTargets`, `AddPhoneRoleTargets` and `DeletePhoneRoleTargets`. All six operations fall under the Phone Roles tag in the Phone reference of the Zoom plugin in Anthropic's knowledge-work-plugins repository.